**What do I get back from `list_sessions()` for building a sidebar row? My dates are coming out wrong.**

In the Claude Agent SDK for Python (v0.1.51 or later), `list_sessions()` returns one `SDKSessionInfo` metadata object per stored conversation. The fields useful for a sidebar row include `session_id`, `summary`, `last_modified`, `git_branch`, `tag` and `custom_title`.

The likely cause of your date problem is that `last_modified` is in milliseconds, so divide it by 1000 before converting. Also, `git_branch`, `tag` and `custom_title` can be empty, so give each a fallback value.

```python
from datetime import datetime
from claude_agent_sdk import list_sessions

# DEMO_DIR is the project directory the sessions ran in (their cwd)
for s in list_sessions(directory=DEMO_DIR):
    modified = datetime.fromtimestamp(s.last_modified / 1000)
    print(s.session_id[:8], s.custom_title or s.summary, modified,
          s.git_branch or "-", s.tag or "-")
```